The Account Information clause in the Official MCP Registry Terms of Service says that users may be required to provide information such as identification or contact details. The request can come during a registration process or in connection with using the Registry or the Model Context Protocol (MCP) servers in it. Whatever a user supplies must be accurate and up to date, and the user agrees to report updates promptly. The clause adds that use of the Registry, which is in preview, may be monitored to ensure quality and verify compliance with the terms.